Draup for Sales, a plugin in the Claude marketplace, lists four tools that fall outside its `accounts_` group (account level) and its `ecosystem_` group (industry level). Two of them build filters, one named for companies and one for news, and the other two relate to deals:

```
build_company_filters_v3
build_news_filters_v3
customers_deals_v3
deals_get_data_count
```